**Thin and interrupted sales history in the inventory-planner skill**

The inventory-planner skill, part of Anthropic's small-business plugin in the GitHub repository anthropics/knowledge-work-plugins, works out what a business should reorder from its sales history. Several of its rules cover cases where that history is short or misleading.

The skill forbids Claude to invent a velocity (units sold per day), a lead time or a stockout date. An item with too little history is reported by SKU, and the gap is never smoothed over.

Seasonality follows the same logic. With at least a year of history, Claude compares the coming period against the same period last year and adjusts. With less than a year, it says so, makes no adjustment and asks the owner, who knows the season better than a short history does. The skill calls a multiplier invented from nine months of data "a guess wearing a suit."

Two further rules guard against distorted numbers. A period when an item was out of stock must not be read as zero demand, because it is suppressed demand and it biases everything downstream. A reorder must also never be sized without subtracting stock that is already inbound.

The detail sits in five reference files:

- `reference/seasonality.md` explains when to adjust, when to ask, and how to say which was done.
- `reference/velocity_and_reorder.md` holds the 7/28-day math, distortion handling and reorder sizing.
- `reference/data_sources.md` covers Shopify, Square, NetSuite and the CSV path, with required fields.
- `reference/po_drafting.md` covers purchase order structure and vendor email drafting.
- `reference/gotchas.md` lists the mistakes that stock out a bestseller or bury cash in a pallet.